Gabriel's Claude Code cloud sessions are getting rejected by an inventory API even though he saved a key for it yesterday. An older key for the same host is also still stored on the environment.

Both are network secrets, keys that Anthropic's agent proxy attaches to requests from an Anthropic-hosted cloud environment. His first stop is the secrets list, under the **Network secrets** row of the **Edit cloud environment** dialog at claude.ai/code, where each secret appears with its hosts. When an entry is marked **Not sent**, the note beneath it explains the reason and what to do about it.

The overlap is worth examining too. For a host that two secrets share, the agent proxy sends only one of them, so the key Gabriel expects may not be the one going out.